Whether a new Claude Developer API key turns out to be a personal key, a service account key, or a legacy workspace key depends on who it is tied to during creation in the Claude Console. A key tied to you is personal, one tied to a service account is a service account key, and one marked **Not linked** is a workspace key. The control that records this choice is named **Linked account**.